**Questions and answers: eligibility and offering class with EFS and ZDR**

These questions concern products that offer Enterprise Frontier Safeguards (EFS) or, on certain models, zero data retention (ZDR) to their own customers, known as end customers. An offering is promptable when end customers give Claude open-ended instructions and get open-ended output, and non-promptable when the product reliably limits either or both.

**Can a coding assistant with EFS on Claude Platform serve anyone who signs up?**
With EFS, it can serve only eligible end customers. People ask it for anything and get the code Claude writes, which makes it promptable. A fraud check, which is non-promptable, could serve other end customers too.

**What happens to the coding assistant's end customers who aren't eligible?**
They can still be served, with standard data retention and human review.

**Does narrowing an assistant to one subject change its class?**
Not by itself. An assistant limited to legal research, for instance, is promptable if end customers ask in their own words and receive Claude's answers as written.

**Where do I start for a non-promptable offering with EFS on AWS?**
For EFS on a cloud platform, a category that includes Claude Platform on AWS, start with the requirements for each kind of offering.

**How does the eligibility check work for a non-promptable offering with ZDR?**
Your Anthropic account team is the one to ask how the check applies.